**Q: Which line items on a Claude API bill go up with `inference_geo: "us"`? Just output tokens?**

All four token categories go up. On Claude 4.6 and later models, US-only inference is billed at 1.1x the standard rate for input tokens, output tokens, cache writes and cache reads. Token usage that would cost $200 at standard rates therefore costs $220, whatever the mix of those categories.

Claude Haiku 5.5 has higher prices for prompts over 100,000 tokens, and the 1.1x multiplier applies to those higher prices as well.

The rule depends on model generation. Models earlier than Claude 4.6 don't support `inference_geo`: they're billed at standard pricing, and requests that include the parameter return a 400 error.